**Q: I've shipped a few Zoom Meeting SDK builds on React Native. My recollection is that `appGroupId` has to be passed at init on iOS or the wrapper won't work. Right?**

That's not how the Zoom plugin in anthropics/knowledge-work-plugins describes it. According to its iOS setup notes for the Meeting SDK React Native wrapper, `appGroupId` is optional. It is one of three optional init fields that the wrapper supports, as observed in the package's sample project:

- `bundleResPath`
- `appGroupId`
- `replaykitBundleIdentifier`

The notes describe these fields together as relevant for a custom resource path and for screen-share style setups. They come into play when an app has one of those needs, and none of the three is listed as mandatory for initialization.